**How do people discover my MCP server inside Claude?**

Submit it for review for publication in the directory. The directory is how people find an MCP server in Claude, where they see it as a connector that gives Claude tools to call. The step comes after hosting: the server needs a public HTTPS URL, because claude.ai, the Claude desktop and mobile apps, and Cowork connect to connectors added by URL from Anthropic's infrastructure. Before real users connect, add sign-in. You can also add the URL to your own Claude account as a custom connector and test the connection, the tool list, and a real call from a chat.